**What does `/matter-close` do in Anthropic's litigation-legal plugin?**

The `/matter-close` skill, part of the litigation-legal plugin in Anthropic's claude-for-legal GitHub repository, ends a litigation matter's active life. It records how the matter turned out, what it finally cost the company (the final exposure) and what counsel learned from it. It then archives the matter so that it leaves the active portfolio, while the record itself is kept rather than deleted. The command needs one argument, the matter's slug, which is the identifier under which the matter is filed; the skill's argument hint is `"[slug]"` and the slug is required.